An organization that wants to get rid of a telemetry destination, meaning a target that receives spans from the Claude API, removes the destination and its workspace list in a single request. That request uses the HTTP `DELETE` method on the path `/v1/organizations/telemetry_destinations/{destination_id}`. The operation is called Delete a Telemetry Destination, it sits among the Claude API's beta organization endpoints, and what it removes can't be restored.